**`effort_supported`, `effort_levels` and `effort_default`**

These fields describe effort in a `models.settings` entry, which changes or adds a model on a self-hosted Claude Managed Agents server. `effort_supported` says whether the model accepts an effort level. `effort_levels` lists the accepted levels, chosen from `low`, `medium`, `high`, `xhigh` and `max`. `effort_default` is the level for a session whose agent names none, and it must be one of `effort_levels`. With `effort_supported: true`, `effort_levels` is required on a model with no built-in levels, and `effort_default` is required on a model with no built-in default.